# Troubleshooting: shell commands in Manual mode in the Claude tab

**Applies to:** Claude Desktop on 3P with Amazon Bedrock, version 19.39161.1 or later.

**Background.** A Claude tab session in **Manual** mode asks the inference provider to review Claude's shell commands and any sub-agents Claude starts. This covers a scheduled task's runs and chats with advanced file analysis on, and it happens even where `autoModeEnabled` is `false`. Each request describes the session with details such as folder paths and a user name. There is no Claude Desktop setting that stops the review.

**A command didn't run and the user saw no prompt.** The review may have flagged it. A flagged command doesn't run, and Claude doesn't ask the user about it.

**Claude refused a command that got no verdict.** Without a verdict, the `builtinToolPolicy` configuration key decides. The default lets the command run, but Claude can refuse when the request's content prevented the review, for instance because the request was too long. Setting `Bash` to `"ask"` in `builtinToolPolicy` makes Claude ask the user first.

**Turns in the Claude tab fail behind a proxy.** Check whether your proxy refuses requests that ask for the review, which can make turns fail. Configure it to pass each request through unchanged.

**Commands on one model are never reviewed.** That is expected on the earlier models: Claude 3 models (including 3.5 and 3.7), Claude Opus 4 and 4.1, and Claude Sonnet 4 and 4.5. Their main conversation doesn't request the review or send session details for it, so `builtinToolPolicy` governs every command.